**I blocked `api.example.com` in our workspace's Claude Tag Bundle, so no channel in that workspace can reach it, correct?**

Not necessarily. In an Anthropic-hosted environment, Agent Proxy looks at Bundles attached to the Slack channel before those attached to the workspace, and it stops at the first level with a matching domain entry or credential. If a Bundle on the channel allows `api.example.com`, the request is decided there and your workspace block never comes into play. A block beats an allow at the same level, but a block at a wider level doesn't override an allow at a narrower one. This is how domain entries work in the Claude Tag API (beta, Claude Enterprise organizations only).